An AI agent that needs to search for prospects, enrich their records and then save the output as a CSV or JSON file has a matching entry among the plugins in the Claude marketplace. That listing describes MCP (Model Context Protocol) search, enrichment, and CSV/JSON export built for AI agents, and the plugin it describes is called FullEnrich.